Creating, polling and reading a Claude Message Batch (Messages API requests run asynchronously) each involve their own Go types, and a batch that uses a beta feature needs the beta version at every step. Creation nests three structs: the batch-level `BetaMessageBatchNewParams`, a `BetaMessageBatchNewParamsRequest` per request, and `BetaMessageBatchNewParamsRequestParams` for what each request sends. Polling passes `BetaMessageBatchGetParams`. Retrieving output passes `BetaMessageBatchResultsParams`, and a successful entry is matched as `BetaMessageBatchSucceededResult`. All six belong with the Go SDK's `client.Beta.Messages.Batches` service.